**Where should Claude's shell commands run?**

Choosing a host for the Claude API bash tool (`bash_20250124`) starts from one fact: any command that arrives in Claude's `tool_use` block is run by your application, in a shell you own. No command deserves trust by default. The shell should sit somewhere walled off, for example inside a container or a virtual machine, under an account that has just enough permission for the task. These two measures are an isolated environment and a least-privileged user.